Before the Claude Academy command-line MCP chatbot (`cli_project.zip`, from the course "Claude with Google Cloud's Vertex AI") is run, it has to be given your Anthropic API key. The key is written between quotation marks as the value of a variable, in the form below. The variable is named `ANTHROPIC_API_KEY`, and the place for the line is the project's `.env` file.

```bash
ANTHROPIC_API_KEY="your-api-key-here"
```